**Briefing: personas and conversation hooks in Common Room's contact-research skill**

*Subject.* The contact-research skill belongs to the partner-built Common Room plugin in Anthropic's knowledge-work-plugins repository. Its last three steps turn data about a contact in the workspace into a persona, a view of the account and a few ways to open a conversation.

*Where the persona comes from.* Spark is Common Room research exposed in the Contact property `sparkSummary`. It supplies the person's professional background, influence signals and a persona, which is Champion, Economic Buyer, Technical Evaluator, End User or Gatekeeper. A related property, `recentSparkSummaries`, is added to the request when the user wants to know how engagement has changed over time.

*When Spark is missing.* The skill sets out two cases for a null `sparkSummary`. Where real activity exists, such as recent actions or website visits, Claude is to infer a persona from that activity and say that it is inferred. Where there is no activity either, the persona is Unknown. The skill's wording on the remaining shortcut is "never guess one from title alone."

*Account context.* Claude then pulls a short snapshot of the contact's company. It covers open opportunities, signals of expansion or churn, whether other contacts at the company are active, and how this person's engagement compares to theirs.

*Conversation angles.* From what has been gathered, Claude picks the 2–3 strongest hooks. The candidates are a recent activity of the contact's own, a page they visited that signals evaluation, a job change or company news, their Spark persona, or their role in an active deal.